Sometimes skill scanning in Claude Desktop on third-party (3P), which looks for malicious user-added skills and plugins, spots something possibly unsafe without being able to confirm it. On Claude Desktop 20.3155.0 or later, a scan may also meet certain files that it can't open, programs for example. Neither situation stops the user, and the skill or plugin remains usable. The result shown in both cases is **Caution**.